**When you think Claude's scan blocked your skill by mistake**

You uploaded a skill or plugin in Claude Enterprise, the security scan marked it **Blocked**, and you believe the result is wrong. Uploading the same files again won't change anything. Instead, take it to a person in your organization with permission to override the result: an Owner, a Primary Owner, or someone whose custom role has **Libraries** set to **Can manage**. Ask that person to allow the version past the scan, which is possible for some results and not for others.